# Glossary: what expires in self-hosted Claude Managed Agents on Kubernetes

**Dispatcher.** The process that the `cma-sandboxes` Helm chart runs in the namespace `cma`. It polls the server for work and gives each session a sandbox pod of its own. Both kinds of credential defined below matter to it.

**Environment key.** The credential that a polling process presents to the server. It lasts 365 days and has to be renewed before that period runs out. The renewal method follows from the key's origin, which the next two entries distinguish.

**Chart-created key.** The environment key that the Helm charts made. Running the server chart's `helm upgrade` during the key's final 60 days renews it.

**Self-created key.** An environment key that you made for workers of your own. The charts renew only their own key, so this one never changes during a `helm upgrade`. You replace it with the admin CLI.

**Admin CLI.** The `cma-server-admin` program, located at the top of the release archive.

**Dispatcher's certificate.** A certificate with a validity of 825 days, which also needs renewal ahead of expiry. To renew it, return to the install step "Create the sandboxes' namespace and certificate" and run its `openssl` command again, along with the two `kubectl` commands that follow it. A dispatcher restart comes last.

**Dispatcher restart.** The closing action when you renew either the chart-created key or the certificate:

```bash
kubectl -n cma rollout restart deployment/cma-dispatcher
```

After a key renewal, the restart is what makes the dispatcher read the key that the upgrade stored.